**Recovering after a failed compaction in Claude Code**

When compaction fails in Claude Code, the right next step is often written in the error itself, so read it before retrying. A command named in the text is the one to run. Without a named command, first fix any error that is displayed, and only afterwards run `/compact`. The message that calls for this procedure is `Could not compact`.